If a self-hosted worker for Claude Managed Agents (beta) handles three work items with tracing set up, the OpenTelemetry backend receives three parent spans, each holding the tool spans of one item. Tracing is set up when the process of the SDK environment worker (Python, TypeScript or Go) has a registered tracer provider and the sandbox has a route to the backend. Without both, the worker's spans don't arrive. The name to search for in the backend is `anthropic.environment.work`, the per-work-item span under which tool spans are nested.